Weighing several APIs of the same kind against each other is a task a user can hand to Claude in one sentence, such as "Compare geocoding APIs on rate limits, auth, and free tier." This request is the comparison example published for Jentic, the Claude marketplace listing that searches more than 10,000 APIs and reports details like auth and rate limits.